Manual authentication is the alternative to programmatic access for MCP tunnels on Claude Platform, a research preview that connects a workspace to private Model Context Protocol servers. With it, you give the tunnel stack static credentials yourself. There are two: the tunnel token from the Claude Console, and a server certificate signed by a CA that you register in the Console.